A network share isn't an acceptable place for the remote server and Claude Code that administrators preinstall on Linux hosts for Claude Desktop SSH remote sessions. Two locations qualify: the host's own disk and a container image. The image is the right choice on hosts where an SSH login starts inside a container, and it has to be the image of that container. In both cases the folder is `/usr/libexec/claude-desktop-ssh`.